Developer API keys on Claude Platform, the secrets that are sent with requests to call Claude, come in three types. There is the personal key, the service account key, and the workspace key, which is legacy. A key's type answers three questions about it: whose identity it acts as, which workspaces it works in, and what event makes it stop working. The **Linked account** setting, chosen during creation in the Claude Console, determines which type you get.